**Q: A dev clicked "Always allow" on one of our managed connector tools in a Code session over SSH. Does that end with the session?**

It might not. Claude Desktop v20.10192.0 (2026-12-29) changed "Always allow" in Code sessions over SSH for third-party (3P) deployments. For tools of the servers in `managedMcpServers`, the MCP servers that your organization configures, the choice could last for later sessions on that same host.

Administrators could prevent the carry-over by setting `mcpPersistentAlwaysAllowEnabled` to `false`. Without that value, your developer's approval may still apply the next time they start a Code session on that SSH host.